Two content blocks closed out the expense-analysis agent run on `claude-sonnet-4-6` in a Claude Cookbook tutorial dated November 24, 2025. Printed output from Claude's own code came first, delivered as a successful Code Execution Result (exit 0). Claude's written summary came second, as a text block. The message reported `end_turn` as its stop reason. The agent was using Programmatic Tool Calling (PTC), the Claude API capability in which Claude invokes tools from code running in the code execution environment instead of making a round trip through the model for each call.